**Q: Most of my matters are run by outside firms. How does a `/matter-intake` log row capture the firm and the in-house people involved?**

Two blocks cover them. In the `_log.yaml` row written by the `/matter-intake` skill (litigation-legal plugin, Anthropic's claude-for-legal repository), `outside_counsel` holds `firm`, `lead`, `email` and `engagement`, while `internal_owners` holds `business_lead`, `hr_partner` and `comms_contact`. The lead partner's email is what the plugin's `/oc-status` command uses to draft status requests, and the engagement letter status is `signed`, `pending` or `none`. The skill's example row, which uses sample data, fills the blocks in as follows:

```yaml
  outside_counsel:
    firm: "Wilson Sonsini"
    lead: "J. Reyes"
    email: "jreyes@wsgr.example.com"
    engagement: signed
  internal_owners:
    business_lead: "Jane Smith"
    hr_partner: null
    comms_contact: null
```